**File names accepted by `CLAUDE_CODE_GIT_BASH_PATH`**

`CLAUDE_CODE_GIT_BASH_PATH`, which points Claude Code on Windows at a Git Bash executable, works only when the file is named `bash.exe`, `sh.exe`, `bash`, or `sh`. Any other name, including the `git-bash.exe` launcher that comes with Git for Windows, makes Claude Code ignore the variable and auto-detect Git Bash as though it were unset. A path that doesn't exist is handled the same way. Both cases log a warning you can see with `--debug`. Versions before v2.1.219 did not check the name.